An astronomy club's observing planner stores one transcript per Claude model, each holding only what that model was shown. When a chat returns to Claude Fable 5.1 after a detour to an older model, the earlier reasoning about target order is missing and the audit shows blocks removed.

Rebuilding history per model, or stripping `thinking` blocks at a switch, is an edit. The Claude API's prefix check requires the conversation before a thinking block to be unchanged, so the edit is a prefix break, reported as `predecessor_missing` when blocks were removed from the middle. The stripped reasoning is gone for good when the conversation comes back.

The fix is to stop stripping. Keep a single history and send the same `messages`, thinking blocks included, to each model. The API already leaves out whatever the current model cannot read.